A consultant's client flips through decks reading mostly the headlines. A title such as "Margins" tells that client only the subject of the slide, not what the analysis found. The consultant also dislikes receiving graphs that turn out not to be actual charts in the file.

The competitive-analysis skill addresses both points. It belongs to the Market Researcher agent plugin in Anthropic's financial-services GitHub repository, and its quality checklist includes content checks that Claude is to run before finishing a competitive landscape deck. One reads "Slide titles state insights, not topics," so a title should carry the finding. Another reads "Charts are real chart objects." If the consultant dictates exact titles, a separate prompt fidelity check has Claude confirm that they match verbatim; creative titles are for cases where the user specifies none.